**IP allowlist entry and outbound connections for a new MCP tunnel install**

An IP allowlist entry and outbound connections are part of the prerequisites for each cluster or host that joins an existing Claude Enterprise MCP tunnel. They are needed for the new cluster or host itself, and they come before deployment. A cluster follows the Helm prerequisites, and a Docker Compose host follows the Docker Compose prerequisites. Both sets include these two items.